Two documents in a matter can give conflicting accounts of when something happened. Settling that conflict belongs to counsel, who may need to interview a witness or pursue further discovery to do it. Claude's instruction in this situation is to enter both versions in the chronology and flag them, leaving the contradiction unresolved. Resolving contradictions is listed among the things that the /chronology skill does not do; the skill is part of the litigation-legal plugin in Anthropic's GitHub repository anthropics/claude-for-legal.